"How much is left, where did it go, and is it getting worse?" A food truck owner asks herself this at the end of a slow month, and she has no wish to build a spreadsheet to find out.

As a Grasshopper Bank customer, she can put such questions to Claude through the Grasshopper Bank connector, an MCP server that connects Claude to her banking data. Its Claude marketplace listing names four activities: querying balances, analyzing spending patterns, retrieving transaction history and surfacing financial trends. All four work through natural language, so she types ordinary sentences. She might ask for her current balance, request last month's transactions, ask what her spending pattern looks like, and then ask which trends appear in her finances.